A team maintains a Java payments library and has an agent run its builds on self-hosted Claude Managed Agents. Since the operator switched on the outbound proxy, `curl` reaches listed hosts from the sandbox, but Maven can't download a single dependency.

This is a limit of the egress gateway, the proxy that lets a sandbox hold a placeholder in place of a real secret. With the gateway on, sandboxes have no other route to the internet. They locate the gateway through `HTTPS_PROXY` and related environment variables, so a program has to read those variables to get out.

Java tools such as Maven and Gradle don't read them, and therefore reach nothing. Adding the repository's hostname to `egress.allowed_hostnames` doesn't solve it alone, because that setting controls where the gateway may connect, and these tools never find the gateway.